Six months into a rollout, a finance director notices that the accounting, legal and marketing teams have each set up Claude Cowork differently, with different plugins (the add-ons used to customize Claude Cowork). He wonders whether this patchwork means the project has failed, and what he should report upward.

Anthropic's guide "Deploying Claude across your organization" says uniformity is not the test: "You don't need every employee using the same plugins to call a deployment successful." The guide sets two conditions instead. Every employee should be more productive than they are today, and there should be a clear path to the next rung of the adoption ladder.

So the director's report can set aside whether the three teams match. It can ask, team by team, whether people are getting more done than before and whether each knows what its next step in adoption is.